**I have two workloads: tagging short messages, and a job that works through several steps. Which is a candidate for running Claude without thinking?**

The tagging job is the candidate. Turning off thinking on the Messages API makes Claude answer with no reasoning first, which saves time and tokens on short, routine tasks. On tasks with several steps it lowers quality, so your multi-step job should keep thinking on. Even for tagging, gather evidence before switching. Run it at `low` effort and measure the speed. If the short task is still too slow at that level, turning thinking off is justified, provided the model allows it. Claude Haiku 5.5 does, through `thinking.type` set to `"disabled"` at `high` effort or lower.